Role-play training scenarios are a follow-up that Claude can generate after it has built battlecards, the per-competitor reference cards for a sales team. Claude uses the competitive intelligence it has gathered to write realistic sales call scenarios for new team members, pulling from actual objections in the team's loss data. An example prompt is: "Create three realistic sales call scenarios using actual objections from our BackupPro losses. Include the objection, our response, and likely follow-up questions."